# Worked Example: A Claude Pro User Tries Built-In and Custom Skills

Dana has a Claude Pro plan and wants two things: a slide deck today, and a way to teach Claude the workflow she follows for her monthly reports. Skills, which give Claude specialized knowledge and workflows, cover both needs.

**Checking the prerequisite.** Pro is an individual plan, like Free, Max, and Ultra, so Dana goes to Settings > Capabilities. She looks for "Code execution and file creation," finds it under the name "Create and edit files" because she has the updated Settings layout, and confirms that it's on.

**Making the deck.** She types, "Create a PowerPoint presentation about Q3 results." She doesn't name a skill. PowerPoint generation is one of Anthropic's built-in skills, available to all users, and with code execution and file creation on, Claude decides from the request that the skill is needed and applies it. The built-in set also includes enhanced Excel spreadsheet creation and manipulation, professional Word document creation, and PDF creation and processing.

**Adding her own workflow.** For the monthly reports, Dana builds a custom skill folder and uploads it:

1. She packages the skill folder as a ZIP file.
2. She opens Customize > Skills, the same page where she can enable example skills.
3. She clicks the "+" button, then "+ Create skill."
4. She selects "Upload a skill" and uploads the ZIP.

The new skill now shows in her skills list, where a toggle turns it on or off.